**Placeholders in the Legal Productivity Plugin**

The Legal Productivity Plugin, published in Anthropic's knowledge-work-plugins GitHub repository, is an AI-powered plugin for in-house legal teams. It is primarily designed for Cowork, Anthropic's agentic desktop application, and it also works in Claude Code. Its files do not assume that a team uses particular products. Instead they write `~~category`, a placeholder that stands for whatever tool the user connects in that category.

The plugin's CONNECTORS.md file explains the design. Plugins are tool-agnostic: they describe workflows in terms of categories such as cloud storage, chat or office suite, rather than specific products. Tools are connected as MCP servers. The `.mcp.json` file pre-configures specific MCP servers, but any MCP server in the same category works.

Cloud storage shows the idea clearly. When a plugin file says `~~cloud storage`, it might mean Box, Egnyte, or any other storage provider with an MCP server. Box and Egnyte are the two servers included for this category, while Dropbox, SharePoint and Google Drive are listed as other options.

Nine categories are used in all, each with its own placeholder:

- calendar: `~~calendar`
- chat: `~~chat`
- cloud storage: `~~cloud storage`
- CLM: `~~CLM`
- CRM: `~~CRM`
- email: `~~email`
- e-signature: `~~e-signature`
- office suite: `~~office suite`
- project tracker: `~~project tracker`

Each placeholder is the category name preceded by two tildes. Multi-word names such as `~~office suite` keep their space.